**The life of one file in the Claude Files API**

Following a single product manual from upload to removal shows how the Files API treats data.

**Upload.** A developer sends the manual to the `/v1/files` endpoint. It goes into Anthropic's storage and receives a unique `file_id`. The upload costs nothing, and the file may be up to 500 MB.

**Use.** Messages API requests cite the `file_id` in a `document` block instead of resending the manual. The file content used in those requests is priced as input tokens.

**Rest.** Between requests the manual remains in storage. It is not scoped to an end user, conversation or session, so any API key with access to the workspace can reach it.

**Removal.** Two events end its storage: someone explicitly deletes it, or it reaches its configured expiration. Until one of those occurs, the file is retained. A request for a `file_id` that does not exist returns a 404 error.

**What this means for data handling.** Anthropic gives the Files API a status under two data-handling headings, zero data retention (ZDR) and HIPAA, the US health privacy law. For `/v1/files` the status under both is "Not eligible". Retention until deletion or expiration is the detail attached to the ZDR status, which fits a feature designed around creating a file once and using it many times.

The product manual in this walkthrough carries no such requirement, so the status does not block it. The outcome differs for any application whose data must be handled under ZDR or under HIPAA: that application cannot rely on the Files API to meet the requirement, since the endpoint qualifies for neither.